**Q: Every feature I ship seems to shift my agent's quality up or down. I'm guessing the answer is an eval set drawn from how customers really use it?**

That guess matches Anthropic's advice. In "Building agents with the Claude Agent SDK" (September 29, 2025), Anthropic says that if an agent's performance varies as features are added, the developer should build a representative test set for programmatic evaluations, also called evals. The article specifies that the test set should be based on customer usage.

The recommendation appears in the article's guidance on testing and improving an agent, among the points for evaluating whether the agent is well-equipped to do its job.